A food-truck locator app's developer wrote his error handler to give up for good on any failed call. During a backlog cleanup on Claude Platform on AWS, several flagged messages were marked as lost after "too many requests" and "service unavailable" responses.

Those two responses shouldn't be final. When the Safety Cases API returns a 429 or 503 error, retry the request later. His handler should put such requests back in the queue.

Pacing matters on his platform too. Message reads, the requests that read a flagged message, have a rate limit on Claude Platform on AWS and on Claude Models on Google Cloud (Anthropic managed), and he needs to keep his reads within it.

A read that keeps returning 503 is a different case: check the workspace's customer-managed key if it has one, and investigate the message another way if it stays unreadable.